Priya, a product manager, wants to try Claude Code on a small internal script, but she rarely opens a terminal and her first attempt at installing a command-line tool ended in error messages she could not interpret. She already pays for a Claude plan.

She can skip the terminal installation altogether by using Claude Code inside Claude Desktop, where nothing has to be installed for Claude Code. She signs in to the Claude Desktop app with her paid Claude plan and opens the "Code" tab.

The same route suits an experienced developer whose terminal install of Claude Code is misbehaving. Claude Desktop is the quickest way to get unblocked in that case: sign in with the paid plan and work from the "Code" tab. A paid Claude plan is the condition for signing in this way.